A localization manager tracks how often an outdated product name still appears in translation files. Her developer's tally disagrees with her manual count, because some lines mention the name twice.

The difference comes from what the `Grep` search tool counts in the Claude Agent SDK for Python. With `output_mode` set to `"count"`, the output has `numMatches`, the total of matching lines, so a line with two mentions adds one. There is an exception: when the `multiline` input is True and the pattern can match a line break, `numMatches` counts total matches instead.

In `"content"` mode, a different key is present: `numLines`, the number of lines in the returned `content` string.

```python
def tally(output: dict) -> int | None:
    if output.get("mode") == "count":
        return output.get("numMatches")
    return output.get("numLines")
```